**Forum thread: "Do I send a 'continue' message after `pause_turn`?" (Claude Python SDK)**

**Original post.** My script calls `claude-opus-5-6` with web search, and a long research request came back with `stop_reason: "pause_turn"`. Should I add a user message asking it to go on, or an empty `tool_result`?

**Accepted reply.** Send neither. Web search is a server tool, which means the Claude API executes it in its own loop, and `pause_turn` reports that this loop was paused on a long-running turn. You resume by handing the paused content back unchanged as an `assistant` message, with the same model, `max_tokens` and `tools`. This version also handles repeated pauses:

```python
client = anthropic.Anthropic()
tools = [{"type": "web_search_20250305", "name": "web_search", "max_uses": 10}]
messages = [{"role": "user", "content": "Survey recent work on coral reef restoration"}]

for _ in range(6):  # first request plus up to five continuations
    response = client.messages.create(
        model="claude-opus-5-6", max_tokens=4096, messages=messages, tools=tools
    )
    if response.stop_reason != "pause_turn":
        break
    messages.append({"role": "assistant", "content": response.content})
```

After the first pause, `messages` is your original user message followed by the paused assistant content. The limit of five is my own choice. Pick any cap, as you would for a retry loop, since a continued turn can pause again.

**Follow-up.** Is anything missing if I add the code execution tool?

**Reply.** Yes. When a response includes a `container`, as it does with code execution, send its ID back in the continuation request as well.

**Another reader.** Ours enables Resumable Messages and the continuation returned a 400.

**Reply.** Resumable Messages are in beta and change the procedure. A request that enables them continues a `pause_turn` response with its resumption token, and a continuation that enables the feature without a token can return a 400 error.